A cleanup task that clears out a finished project's chats can't assume that everything attached went with them. Code artifacts such as Claude Docs documents survive a chat deletion, although the chat's other artifacts are deleted. In Claude Enterprise, removing those code artifacts, or chats, files, projects, and project documents, uses the Compliance API while it is on, with an Enterprise Admin API key scoped to `delete:compliance_user_data`.